Recording buttons in a Zoom Video SDK for Web app can be limited to a host who is able to record (`isHost && canRecord`) and varied by state: "Start Recording" when neither recording nor paused, "Pause" plus "Stop" while recording, "Resume" plus "Stop" while paused. Each button's handler awaits one recording-client method in a try/catch: `startCloudRecording()`, `pauseCloudRecording()`, `resumeCloudRecording()` or `stopCloudRecording()`. That design comes from `RecordingControls`, the React example in the Zoom plugin of anthropics/knowledge-work-plugins, whose pause handler reads:

```typescript
const pauseRecording = async () => {
  try {
    await recordingClient.pauseCloudRecording();
  } catch (error) {
    console.error('Pause recording failed:', error);
  }
};
```